**Before I ship `"response_inclusion": "excluded"` on web fetch, what won't it do?**

Two things. First, it won't change token usage. When a code execution call consumes a fetched page, Claude reads what the code outputs rather than the fetch blocks, so dropping those blocks from the Claude API response leaves the token count where it was.

Second, it won't remove every fetch result. When Claude calls web fetch directly, the result is always returned in full. The same holds for fetches made by a code execution call that paused before completing. The API keeps these intact so that you can send them back in your next request.

What the setting does remove is the nested `server_tool_use` and result block pairs consumed by a completed code execution call in the same response. It requires `web_fetch_20260318` or later.